**Q: Each quarter we spin up project groups in Claude Enterprise and tear down old ones. What would automating that lifecycle take?**

It takes three Admin API calls and one write scope. With an Enterprise Admin API key carrying `write:rbac_groups`, you can:

- Create a group with `POST /v1/organizations/rbac_groups`.
- Rename it with `POST /v1/organizations/rbac_groups/{rbac_group_id}`.
- Delete it with `DELETE /v1/organizations/rbac_groups/{rbac_group_id}`.

Checking what exists before you act is a read. `GET /v1/organizations/rbac_groups` and `GET /v1/organizations/rbac_groups/{rbac_group_id}` read the groups and the custom roles attached to each, and they need `read:rbac_groups`.

One step stays manual: attaching a custom role to a new group is done in claude.ai organization settings, because the API can only read those attachments. Group endpoints exist for Claude Enterprise (claude.ai) organizations and are not available to Claude Console organizations.